Shoppers typing into a furniture store's search box get their queries rewritten by Claude into catalog keywords. The developer wants no deliberation at all on these tiny jobs, and has been stripping reasoning out of responses after they arrive.

What she is seeing is adaptive thinking, Claude's per-request choice of whether and how long to reason, which the Messages API has on by default. The Messages API has an off switch:

```text
thinking: {"type": "disabled"}
```

It comes with a condition: it turns thinking off only on models that accept the `disabled` value, so she needs to confirm that her model is one of them. If it isn't, the main control is effort, where the `low` level has Claude think as little as possible. The switch belongs to Messages API requests; in Managed Agents, adaptive thinking is always on.